**I've got a `CompletableFuture` of a batch page from Anthropic's Java client. How do the actual batches reach my code?**

Through a subscription. In the Anthropic Java SDK, `client.async().messages().batches().list()` returns a `CompletableFuture<BatchListPageAsync>`. Once the page is available, call `autoPager()` on it. On the asynchronous client that method returns an `AsyncStreamResponse`, and you receive its items by passing a callback to `subscribe`.

```java
import com.anthropic.models.messages.batches.BatchListPageAsync;
import java.util.concurrent.CompletableFuture;

CompletableFuture<BatchListPageAsync> pageFuture = client.async().messages().batches().list();

pageFuture.thenAccept(page -> page.autoPager().subscribe(batch -> {
    IO.println(batch);
}));
```

The auto-pager fetches further pages as needed, so the callback sees batches from all pages. This lambda handles items only. For errors or completion, subscribe with an `AsyncStreamResponse.Handler<>`, or chain `onCompleteFuture()` after `subscribe(...)`.